At halftime, thousands of fans open a sports trivia app at once, and some requests to Claude fail. The developer's workaround scans error text for status numbers.

Typed cases exist for this. Claude for Foundation Models, the beta Swift package that runs Claude through Apple's Foundation Models framework on the OS 27 betas, maps some Claude API errors onto Apple's `LanguageModelError`. Rate limit errors (HTTP 429) and overloaded errors (HTTP 529) both become `.rateLimited`. A request that runs past the configured timeout becomes `.timeout`.

```swift
do {
  let response = try await session.respond(to: prompt)
  print(response.content)
} catch let error as LanguageModelError {
  // `.rateLimited` and `.timeout` arrive here.
} catch {
  // `ClaudeError` cases, other API errors, and transport errors.
}
```

On `.rateLimited`, a common pattern is to answer that one turn with `SystemLanguageModel`, Apple's on-device model. Queuing the request or showing the fan a retry button are the other usual choices.